# Code review: an activity panel that misreads tool results

This pull request renders tool results from the TypeScript Agent SDK in an activity panel. Three lines need changes.

```typescript
const isNew = write.structuredPatch.length === 0;          // 1
const label = `${glob.totalMatches} files matched`;        // 2
const links = search.results.flatMap((r) => r.content);    // 3
```

**Line 1, `write` is a `FileWriteOutput` from the `Write` tool.** A created file does come back with an empty `structuredPatch` and a null `originalFile`, but so does an overwrite whose previous content exceeds about 10 MB, because Claude Code skips the diff there. The patch is also empty when the write changed nothing or the diff timed out. An ordinary overwrite carries the earlier text in `originalFile`. Test `type` instead, which is `"create"` or `"update"`.

**Line 2, `glob` is a `GlobOutput` from the `Glob` tool.** `totalMatches` is the number of matching files before truncation. When `countIsComplete` is false, the underlying search cut off its own output and the number is only a lower bound. Both fields are optional and need Claude Code v2.1.191 or later, so the label can also print `undefined`.

**Line 3, `search` is a `WebSearchOutput` from the `WebSearch` tool.** Besides `query`, `durationSeconds` and an optional `searchCount`, it has `results`, whose entries are a union. An entry is either a plain string or an object with `tool_use_id` and a `content` array of `{ title, url }` items. A string has no `content`.

Suggested replacement:

```typescript
const isNew = write.type === "create";

const label =
  glob.totalMatches === undefined
    ? `${glob.numFiles} files listed`
    : glob.countIsComplete === false
      ? `at least ${glob.totalMatches} files matched`
      : `${glob.totalMatches} files matched`;

const links = search.results.flatMap((r) =>
  typeof r === "string" ? [] : r.content
);
```